**How should a CI pipeline get an `org:admin` token for the Claude Admin API? There's nobody around to run `ant auth login`.**

Mint the token with Workload Identity Federation (WIF). The `ant auth login` command of the `ant` CLI is an interactive sign-in, suited to a person working at a terminal. For CI and any other non-interactive workload, WIF is the way to obtain the access token with the `org:admin` scope.

After minting, the pipeline uses it like any Admin API access token. It goes in the `authorization: Bearer` header, and the default SDK client reads an access token from `ANTHROPIC_AUTH_TOKEN`. Leave `ANTHROPIC_API_KEY` unset in the job, since the SDK and CLI send the key when that variable is set.